The accessibility-review skill in Anthropic's Design plugin (knowledge-work-plugins repository) delivers its WCAG 2.1 AA audit as a Markdown report. The template opens with a summary that counts issues by severity:

```markdown
### Summary
**Issues found:** [X] | **Critical:** [X] | **Major:** [X] | **Minor:** [X]
```

Four findings tables follow, one each for Perceivable, Operable, Understandable and Robust. Each row gives an issue with its WCAG criterion, its severity and a recommended fix.